If Gmail hits an authentication problem or Zoho Desk was never linked, a Business Pulse report records it with a reason, in entries such as "Gmail — auth error" or "Zoho Desk — not connected". The same closing block states the date range covered, names the connectors that did return data, and flags any TODO thresholds still set to default values. In the output template of the business-pulse skill, from Anthropic's Small Business plugin, that block is the Appendix.